**Why Claude Office add-in data follows the web origin**

Data stored by the Claude Office add-in belongs to a web origin, the combination `scheme://host:port`, because the add-in runs as a page inside an embedded browser. Windows uses WebView2 for this and macOS uses WKWebView, and both assign IndexedDB storage by origin under the same rules as Chrome or Safari. The address that Office loads comes from the `<SourceLocation>` URL in the add-in's manifest. Anthropic's `claude-for-msft-365-install` plugin notes that this file also carries an `<Id>` and a `<Version>` but stores none of the user's data: the manifest only points.